**OAuth token refresh on a self-hosted server**

OAuth token refresh on a self-hosted Claude Managed Agents server depends on an allowed host. You must allow the host of the token endpoint. If that host isn't allowed, the agent keeps working only until its current token expires, and at that point it loses access.